**A bug report: every streamed reply logs an empty ending**

Picture a logging layer for the Claude Messages API that records why each generation ended, yet shows `null` for every streamed call. The likely cause is that it takes `stop_reason` from the very first event, `message_start`, where the field is `null`. The value arrives in exactly one event type during a stream, and the remaining events leave it out. The fix is to read `stop_reason` from `message_delta`.